**Resource validation pattern**

Resource validation, one of the common patterns in the plugin-dev plugin's command-development skill, lets a Claude Code plugin command verify that a required plugin file exists. It runs `test -f` through the bash-execution syntax (an exclamation mark and a command in backticks) on a path under `${CLAUDE_PLUGIN_ROOT}`, the environment variable for the plugin's root:

```markdown
Check exists: !`test -f ${CLAUDE_PLUGIN_ROOT}/path/file && echo "YES" || echo "NO"`
```

The line echoes "YES" if the file is there and "NO" if it is not.